**Q: Our internal tool isn't on the list of services Claude connects to. How much work is it for a developer to build a connection, and is there anything that handles the auth plumbing?**

Anthropic said in its May 1, 2025 announcement that developers can create their own Claude Integrations in as little as 30 minutes. An Integration connects an app or tool to Claude through a remote server that uses the Model Context Protocol (MCP), an open standard connecting AI apps to tools and data. Anthropic named two routes: using its documentation, or using solutions like Cloudflare that provide built-in OAuth authentication, transport handling and integrated deployment. The 30-minute figure is Anthropic's lower bound, stated as "as little as 30 minutes."